After a handful of tries, a product team's AI-generated release reports still come out with inconsistent layout and errors nobody catches. The team lead is ready to conclude the task is too hard for AI.

Claude Academy's tutorial "Building AI-fluent organizations" has an example that follows one demanding task over fifty attempts and tracks task success, meaning how often the result comes out right. Success climbs first as the team refines the prompt language and adds a skill so that output formatting runs reliably. It climbs again when the team adds a rubric so the AI checks its own work, along with adversarial checks for extra validation.

The product team can try the same sequence: tighten the prompt, add a skill for the layout problem, then introduce a rubric and adversarial checks for the missed errors.